**An unconfirmed command doesn't block the line**

You take a while to confirm a shell command, and in the meantime commands issued after it finish first. That is allowed, because waiting for confirmation leaves the shell free. A command that is actually running is another matter: it can make the thread's next command wait, even one from an unrelated script. These are the order rules for `bash` calls in cloud environments of Claude Managed Agents sessions that use async tools, which are in beta.